**Q: My support agent reads a customer profile, looks up their orders, then checks inventory. Each step is simple, so why do latency and token use pile up?**

That cost comes from how standard tool use works on the Claude API. Every tool call is its own round trip: Claude calls the tool, the result enters Claude's context, Claude reasons about it, and only then does it call the next tool.

Your sequence of reading the profile, looking up orders and checking inventory is therefore three round trips. Each one adds latency and tokens, even though most of the intermediate data is never needed again. Programmatic tool calling, where Claude composes the calls into a single script, is the alternative for this kind of chain.